**Q: I only lurk on MCP and haven't contributed code, but I have a worry about how the community is run. Is there somewhere to raise it, and will anyone senior hear it?**

Yes. The Model Context Protocol's Governance Working Group acts as a voice channel for both contributors and observers, so you don't need to be a contributor. Raise the concern in the `#governance-wg` channel or bring it to the group's monthly working session. If it needs Core Maintainer attention, the group's Lead carries it to the monthly meeting of Core Maintainers and the leads of Working Groups and Interest Groups (WG/IG leads). The channel is advisory and non-binding, which means the group surfaces your concern to Core Maintainers but cannot oblige them to act on it.